After pulling the newer copy of Anthropic's issue-tracker agent example, a solo founder copies over the settings file from his previous setup. He notices it is named `.env.local` and asks whether the app will still pick it up.

The newer version reads a different file. The Linear × Claude Managed Agents example, which connects Linear to Anthropic's hosted runtime for stateful, tool-using agents, moved from the anthropics/claude-cookbooks repository to anthropics/claude-quickstarts, and the configuration file changed with the move:

```
old (claude-cookbooks):    .env.local
new (claude-quickstarts):  .env
```

His configuration therefore needs to be in `.env` for the claude-quickstarts version. This was one of four changes in the move; the others concern how the agent and environment are created, the Anthropic webhook route, and which Linear workspaces may install the agent.